A genomics researcher looks through her transferred projects for an alignment output that a cluster job produced last autumn. The chat that launched the job is there, but the output file isn't. The cause is how the standalone Claude Science app handled unsaved files. The app clears files that Claude made but didn't save as artifacts (the app's saved outputs) or into the user's own folders. Some results of remote jobs fall into this group. Those files don't come over when app work is added to Claude at claude.ai/move-claude-science.

She may still be able to recover the output from where the job ran: results that stayed on her cluster or server can still be copied from there. Saved files, including figures and PDFs, do come over with the projects she chooses.